Kenji, a lab technician at a company on a Team plan, asks Claude to write and run a script that tidies up measurement data. Before he starts, he wants to know where the work would physically happen, and whether the code would run loose on his workstation alongside everything else.

On Team and Enterprise plans, a Claude Cowork session can run in one of two places: in the cloud or locally. A session in the cloud uses Anthropic's infrastructure instead of the member's machine. In a local session, Claude's work runs on the user's own computer, and code runs in an isolated virtual machine. If Kenji's task runs as a local Cowork session, the work happens on his workstation, and the script that Claude runs stays inside that isolated virtual machine.